# Comparing the `auth` branches of a vault credential

The `anthropic_beta_vault_credentials` data source in the Anthropic Terraform provider (public beta) lists a vault's credentials in `items`. A credential's authentication configuration is in `items.auth`, which has three read-only branches: `environment_variable`, `mcp_oauth` and `static_bearer`.

| Branch | Direct attributes | Attributes marked Sensitive |
|---|---|---|
| `environment_variable` | `secret_name`, `injection_location`, `networking` | none |
| `mcp_oauth` | `mcp_server_url`, `expires_at`, `refresh` | `mcp_server_url`, `refresh.token_endpoint` |
| `static_bearer` | `mcp_server_url` | `mcp_server_url` |

The `environment_variable` branch describes the substitution of a secret value into outbound requests. Its `injection_location` consists of two Booleans. One, `body`, reports whether the placeholder is substituted in the request body. The other, `header`, reports whether the placeholder is substituted in request header values.

The `mcp_oauth` branch describes authentication against an MCP server, and it is the branch that has a `refresh` attribute, which holds the refresh token configuration if the credential supports token refresh. Within `refresh`, `token_endpoint` is the URL used to refresh the access token, and `client_id` is the OAuth client ID used in doing so. The `scope` attribute gives the OAuth scope for the refresh request, `resource` gives the OAuth resource indicator, and `token_endpoint_auth` is a further nested attribute.

The `static_bearer` branch shares one attribute name with `mcp_oauth`. In both, `mcp_server_url` is the URL of the MCP server that the credential authenticates against.